Porting a hand-written streaming client for the Claude Messages API to an Anthropic SDK changes how mid-stream failures show up. In the hand-written version, a failure such as an `overloaded_error` is one more server-sent event to dispatch on. After the port, that event is no longer passed to the application: the SDK terminates the stream and the reading code, for example a Python loop over `stream.text_stream`, gets an error. The event that only the direct HTTP integration sees is the one named `error`, sent as `event: error`.